# Side by side: the beta tool runner and a thread helper you create

Claude's SDKs can put a conversation on a message thread in two ways. Message threads are a beta feature that keeps the conversation on the server so that later requests carry only new messages. You can create the SDK thread helper yourself, or you can use the beta tool runner, which uses a thread by default.

| | Helper you create | Tool runner that creates its own thread |
| --- | --- | --- |
| Uses a thread | By your choice | Unless you opt out at creation |
| `continue_unthreaded` | Only if you set it | On by default |
| `thread_unsupported_request` error | Reaches your code without that setting | Carries on without `thread` |

The helper handles the protocol. It adds the `message-threads-2026-08-12` header to each request on the thread, opens with a create request, and afterward sends continue requests that hold only new messages and omit `system` and `tools`.

To give a helper the runner's behavior, set `unsupported_request_behavior` when you create it. TypeScript, Java and PHP spell the option `unsupportedRequestBehavior`, and Go and C# spell it `UnsupportedRequestBehavior`. The value is `continue_unthreaded`, written `:continue_unthreaded` in Ruby, `CONTINUE_UNTHREADED` in Java, `ContinueUnthreaded` in C# and `BetaMessageThreadUnsupportedRequestBehaviorContinueUnthreaded` in Go.

That value has a second effect. The API might be unable to store some conversations. The sign is that a replay (the full conversation in a new create request) is followed by a continue request that returns `thread_not_found` again. A helper with the setting then stops using `thread`, while one without it replays on every turn.

To run the tool runner with no thread at all, turn the default off when you create it:

- Python: `tool_runner(..., thread=False)`
- TypeScript: `toolRunner({ ..., thread: false })`
- C#: `ToolRunner(parameters, tools, thread: false)`
- Go: `BetaToolRunnerParams{DisableThread: true}`